SEP-2149, created 2025-01-15, gave existing Model Context Protocol (MCP) Working Groups and Interest Groups a transition period of 8 weeks from its acceptance in which to write a charter conforming to its template. Throughout that period, those groups continued to operate under their current processes. The SEP, titled MCP Group Governance and Charter Template, has Final status and records the design as it was accepted.